Is Claude Code using your organization's LLM gateway credential, or only your claude.ai account? Run `/status` and read the **Status** tab. (An LLM gateway is a proxy between Claude Code and the model provider.) You need to supply the credential yourself if a claude.ai account appears under `Login method` while the gateway credential appears on no other line. The credential is active if `ANTHROPIC_AUTH_TOKEN`, `ANTHROPIC_API_KEY`, or an `apiKeyHelper` is named on the `Auth token` or `API key` line.